Checking the MCPB manifest schema v0.4 comes down to requesting the headers of its schema file in the `anthropics/mcpb` repository and reading the first line returned. This pipeline does both steps:

```bash
curl -sI https://raw.githubusercontent.com/anthropics/mcpb/main/schemas/mcpb-manifest-v0.4.schema.json | head -1
```

It is one of the verification commands that Anthropic's mcp-server-dev plugin supplies for its pinned versions, and it appears in the `build-mcp-server` skill's `versions.md` reference.